At a bicycle manufacturer, a warranty claim passes through many steps: check the purchase date, confirm the model, apply an exception for dealer sales, then approve. The process owner, Henrik, doubts that an AI agent could keep to rules so particular to his company.

Ashwin Sreenivas, a CTO and co-founder, spoke to that doubt on Anthropic's customer support solutions page. "Claude is uniquely skilled at understanding and following intricate, multi-step processes with high accuracy," he said. He added: "It can navigate the nuanced business logic of each company's support processes, while catching potential errors before they happen." Business logic means the rules that a company applies in its own procedures, such as Henrik's dealer exception. Sreenivas makes three claims about Claude in his testimonial: accurate following of multi-step processes, handling of company-specific logic, and early detection of potential errors.